An auction site's backend is written in Go, and its product manager has two timing wishes: a recap of closed lots on Fridays at 8 PM New York time, and a bid check every twenty seconds.

The recap suits a scheduled deployment in Claude Managed Agents, a beta feature that starts agent sessions on a timetable. The timetable is the `schedule` object, made of a `type` set to `"cron"`, a cron `expression` and a `timezone`:

```json
{"type": "cron", "expression": "0 20 * * 5", "timezone": "America/New_York"}
```

The Go SDK capitalizes these names as `Schedule`, `Expression` and `Timezone`, and so does the C# SDK.

The twenty-second bid check cannot be expressed. Minute-level granularity is the finest that a deployment's schedule supports, so anything measured in seconds is out of range.